# How to enable HIPAA readiness in the Claude Console

HIPAA readiness lets an organization process protected health information (PHI) through eligible Claude API features under a Business Associate Agreement (BAA). Eligible organizations can turn it on themselves in the Claude Console with Anthropic's standard BAA. An organization that requires a negotiated BAA works with its account team instead.

**Before you start:** the self-serve configuration isn't offered to an organization that has a zero data retention (ZDR) arrangement. The HIPAA Implementation Guide at https://trust.anthropic.com/resources explains how the BAA applies in that case. Claude Platform on AWS and Claude Models on Google Cloud (Anthropic managed) have further requirements of their own.

1. **Open the Data privacy page.** Go to `platform.claude.com/data-controls/privacy` in the Claude Console. If that address opens a different page, continue on the page it opens.
2. **Find the HIPAA compliance card.** It appears for organization admins who hold the HIPAA management permission. When the page has a dropdown menu at the top and the card is absent, choose **Organization** in that menu.
3. **Download both documents.** These are the Business Associate Agreement and the HIPAA Implementation Guide. Each step unlocks only after the prior document has been downloaded.
4. **Accept the agreement.** You accept as an authorized legal representative of your organization, and the enablement is tied to the exact BAA version that you downloaded. The change is permanent: after HIPAA readiness is on, an administrator can't disable it.
5. **Wait for the controls.** They can take up to an hour to apply after acceptance.

If your organization is eligible but you can't open the page or find the option, ask an organization admin to complete these steps.